The Claude Fable 5.2 and Mythos 5.2 System Card, a detailed document about those two models, has a `/document/` segment in its URL: https://www.anthropic.com/document/claude-fable-5-2-mythos-5-2-system-card. The other two Fable and Mythos cards have none. The Claude Fable 5.1 and Mythos 5.1 System Card is at https://www.anthropic.com/claude-fable-5-1-mythos-5-1-system-card, and the Claude Fable 5 and Mythos 5 System Card is at https://www.anthropic.com/claude-fable-5-mythos-5-system-card.